**I'm setting up the Claude Code Base Action for the first time. How do I hand it my Claude Code settings?**

Use the `settings` input of `anthropics/claude-code-base-action`, the GitHub Action that runs Claude Code inside a workflow. It accepts two forms. The first is a path to a JSON file containing Claude Code settings:

```yaml
- name: Run Claude Code with settings file
  uses: anthropics/claude-code-base-action@beta
  with:
    prompt: "Your prompt here"
    settings: "path/to/settings.json"
    anthropic_api_key: ${{ secrets.ANTHROPIC_API_KEY }}
```

The second is the JSON itself, written as an inline string in the workflow step:

```yaml
    settings: |
      {
        "env": {
          "DEBUG": "true",
          "API_URL": "https://api.example.com"
        }
      }
```

Both forms go through the same input, so you choose between keeping the configuration in a separate file and keeping it next to the step that uses it.